The `.claude/skills` directory in a session's repositories is a place where an agent on self-hosted Claude Managed Agents can find skills and follow them. Consequently, anyone able to commit to that directory can instruct the agent. Whether the server tells the agent to look there depends on `git.repository_skills` (`CMA_GIT__REPOSITORY_SKILLS`), which is `true` by default. A value of `false` doesn't make the skills unreachable: an agent that lists the repository's files can still come across a skill and follow it.